`client.beta.sessions.resources.add` attaches a resource to a Claude Managed Agents (beta) session from Python or TypeScript. The method is named `add`, not `create`, and the Go form is `client.Beta.Sessions.Resources.Add`. It accepts two resource types, `file` and `github_repository`. A `memory_store` resource cannot be attached this way, because memory stores attach only when the session is created. Self-hosted environments reject both `file` and `github_repository`. The REST operation behind the method is AddResource:

```http
POST /v1/sessions/{session_id}/resources
```